A manufacturing skill that states a count, total or ratio needs one common standard for where that number came from. In the Claude for Manufacturing plugin, published in Anthropic's claude-plugins-official repository on GitHub, that standard is not written separately for each skill. It sits in a single shared file that applies to any skill in the plugin whenever its output contains a number. The file is `shared/computed-figures.md`, headed "Computed figures — a number is printed, never retyped."